**A session with attached stores on a worker that ignores them**

One misconfiguration in self-hosted Claude Managed Agents (beta) lets a session proceed while its memory is missing: the system prompt tells the agent about attached memory stores, yet no store was downloaded and nothing gets synced. This happens when the `EnvironmentWorker` serving the session has memory support turned off. Turning it off is appropriate only where no session attaches stores. The switch is the sync interval itself, set to `None` in Python, `null` in TypeScript or a negative duration in Go.

```python
EnvironmentWorker(client, environment_id=environment_id, environment_key=environment_key,
                  workdir="/workspace", memory_sync_interval=None)
```